Asking a question in plain English and having the Python written, the charts built, and the analysis iterated on is how analysts work at some investment firms. The tool is an in-house analyst assistant that those firms have built on Claude. Among systematic managers, it is paired with batch pipelines converting archived filings, transcripts, and news into features, according to "The AI Investment Firm", a guide from Anthropic.